**Q: Searching channels in Zoom Team Chat only reads data, so it should be some `team_chat:read:` scope, right?**

No. The endpoint for searching a user's or an account's channels is listed with a write-type granular OAuth scope. The granular scope reference in the Zoom plugin of Anthropic's knowledge-work-plugins repository gives it two forms:

```
team_chat:write:search_channels
team_chat:write:search_channels:admin
```

The row, titled "Search user's or account's channels", sits among the account-level Team Chat channel endpoints. Its neighbours that fetch data do use the read action; listing the account's public channels, for instance, uses `team_chat:read:list_channels:admin`. Channel search is paired with `write`, and no read-type scope appears for it.